**What are the `resources/` and `provider/` folders inside the Anthropic Terraform provider's examples directory?**

They hold documentation snippets. In the `anthropics/terraform-provider-anthropic` repository, the files in `examples/resources/` and `examples/provider/` are the snippets that appear on the reference pages in `docs`. If you want one of the complete configurations that can be copied and run, look instead at the examples listed under `examples/organization/`, such as `federated-ci`, or under `examples/managed-agents/`, such as `coding-agent` and `scheduled-deployment`.